"GDPval: Evaluating AI Model Performance on Real-World Economically Valuable Tasks" is the 2025 OpenAI publication behind the GDPval benchmark. The benchmark tests knowledge-work deliverables, and grading is done against task rubrics. It is one of the benchmarks on which Anthropic measured Claude Fable 5 at different effort levels for its Claude Platform guide to balancing cost and intelligence.